**Why tightening the limit failed late in the month**

An engineering manager at an online retailer wants to cut costs, so she runs a script that drops every active agent's spending limit to one dollar. It works for the newer jobs and returns a 400 for those that have already spent more.

That is how session budgets behave in Claude Managed Agents (beta header `managed-agents-2026-04-01`). A budget's cap, `max_list_cost`, can be lowered with `sessions.update`, but it must stay above the list cost the session has consumed. A value equal to or below that spend is rejected, so an update can never wedge a session against its own spending history.

Her script should check spend first. In the Python SDK (`anthropic>=0.121.0`), amounts are integer strings in cents:

```python
import anthropic

client = anthropic.Anthropic()
BETAS = ["managed-agents-2026-04-01"]

current = client.beta.sessions.retrieve(session.id, betas=BETAS)
if int(current.usage.list_cost.amount) < 100:
    client.beta.sessions.update(
        session.id,
        budget={"type": "limit", "max_list_cost": {"currency": "USD", "amount": "100"}},
        betas=BETAS,
    )
```